A Key Management System (KMS) is a centralized solution for storing, accessing and managing secret keys, including Claude API keys. It becomes useful as an organization scales and its keys and other secrets multiply. A KMS keeps all secrets in one secure, encrypted location and supports fine-grained access controls over who can view or use specific keys. It records audit trails of access and changes for compliance and security purposes, and it makes regular key rotation easy. Many KMS solutions also integrate with popular cloud platforms and development tools.